**Worked example: improving a customer call briefing in the agent-sdk-workshop Chief of Staff breakout**

Priya is doing the Chief of Staff exercise in Anthropic's agent-sdk-workshop and wants a better briefing for a customer call. From the repo root she types:

```bash
./workshop breakout chief-of-staff
```

Hitting Enter would start the default task, board meeting prep. She types one of the workshop's test prompts instead: "Prep me for the Ironvane Freight Systems call on Thursday."

The agent works from mock data. There is a calendar of the next few days' meetings with context-rich notes. There are documents, namely account notes for an upcoming customer call, board pre-read questions and a Q1 priorities draft. A knowledge base supplies exec communication preferences, board protocol and email templates.

Suppose the first briefing leaves Priya unsure what the CEO has to decide. The system prompt is where the workshop locates most of the improvement, so she edits it to require three sections in every briefing:

- **Context**: what's happening
- **Ask**: what decision is needed
- **Recommendation**: the agent's take

She reruns the Ironvane task and reads the result before touching anything else. That follows the workshop's loop of edit, run, read, edit, with a run after every change.

Next she enters "I prefer one-line bullets, not full sentences. Remember that." and launches the agent once more, as that test prompt calls for, to see whether the preference carried over. Two suggested prompts remain for later rounds: a follow-up email to Morgan Lee, and the hardest board question with an answer.